# Building a Traced Script in Three Stages with the Anthropic Python SDK

This tutorial assembles a Python script that sends an event to a Claude session and shows the call inside an OpenTelemetry trace of your own. A trace is made of spans, each of which records one operation.

## Stage one: import

Four import lines cover the Anthropic client, the tracing entry point, the tracer provider class and the two console export classes.

```python
from anthropic import Anthropic
from opentelemetry import trace
from opentelemetry.sdk.trace import TracerProvider
from opentelemetry.sdk.trace.export import ConsoleSpanExporter, SimpleSpanProcessor
```

## Stage two: register, then create a client

Build the provider, attach a span processor and register the provider. After that, a plain `Anthropic()` with no tracing arguments is enough. Order is the condition to respect: registration has to be finished before the first call that should be traced.

```python
provider = TracerProvider()
provider.add_span_processor(SimpleSpanProcessor(ConsoleSpanExporter()))
trace.set_tracer_provider(provider)

client = Anthropic()
```

## Stage three: open your own span around the call

Ask for a tracer named after your service and start a span for the unit of work. The SDK call goes in the body of the `with` block. This example uses the beta sessions API and assumes that `session` already refers to a session.

```python
tracer = trace.get_tracer("my-service")

with tracer.start_as_current_span("summarize_issues"):
    client.beta.sessions.events.send(
        session.id,
        events=[{"type": "user.message", "content": [{"type": "text", "text": "Summarize the open issues"}]}],
    )
```

## What the trace contains

From the outside in, the order is `summarize_issues`, then the SDK span, then the API span. The SDK call was made while your span was current, and that is what connects the Claude API span to your trace.